**Who pays for the summary of Claude's thinking?**

*So Claude reasons, and then something writes up a summary of that reasoning. Am I paying for both? Or, if I'm lucky, just the shorter one?*

Neither guess is right. Producing the summary costs nothing on the Claude API, but the charge follows the full thinking behind it. When Claude generates that thinking, every token of it is billed as output. The same rule carries into later turns: a thinking block that remains in the context is billed as input, and it is measured at the length of the complete thinking. A short summary tells you little about cost, so read `usage.output_tokens_details.thinking_tokens` for the amount of thinking in a response.